Correcting a typo in a Claude Desktop on 3P announcement shows the message again to people who had closed it, because by default an edit to the `title` or `body` makes it reappear. An administrator who wants to revise the wording without that effect can give the message an identifier, after which it reappears only when the identifier itself is changed. That identifier is the optional `id` attribute of the `organizationAnnouncement` key, supported since version 5.1231.0.